A skipped result on a tool call in the Claude Agent SDK for TypeScript can come from its position in the reply. Since release 0.3.345, a call that follows a question to the user and has not begun by the time of the answer is skipped. Read-only tools are the only ones allowed to begin while the question is open. This handling applies to calls placed after `AskUserQuestion` within one reply.